**Q: Honestly, wouldn't it be simpler to just label all of Contracts as "same in California" and move on? Why does the claude-for-legal skill avoid that?**

Because the label would be accurate for only part of the subject. The `bar-prep-questions` skill in the Law Student plugin of Anthropic's claude-for-legal repository uses Contracts as its example of why subject-level divergence tags mislead.

Contracts includes rules where California diverges, namely its specific statute of frauds carve-outs and CA-specific consumer contract rules. It also includes rules where California does not diverge, such as UCC § 2-207 and Restatement § 71 consideration. Stamping all of these with one tag like "[CA does not materially diverge on this subject]" hides the divergences that matter, so Claude is told to tag each rule individually.